A craft brewery's internal assistant can discuss recipes all day, but when the head brewer asks how much malt is left or wants keg labels printed, a person still has to leave the chat. Stock levels sit behind an inventory web service, and labels come from an old desktop application with nothing but windows and buttons.

The Claude Messages API has a feature for each. Tool use gives Claude tools that call external services and APIs, so the developer would provide a tool that queries the inventory service. The computer use tool controls desktop computer environments, which suits the label program, since it offers no API to call.

The deciding question is what the outside system exposes: a callable service points to tool use, and a desktop points to computer use. For webpages there is also the browser use tool, which works in a browser that the developer runs.